One checkbox labeled "eligible" sits beside each feature in a comparison chart that a technical blogger is drafting about agent frameworks for slow jobs. She ticks it for the Claude Platform feature that lets an agent keep replying while a build runs, then hesitates over what the tick means.

That feature is async tools on the Messages API, and it has two data handling statuses that need separate columns. For zero data retention (ZDR), async tools are eligible. Restrictions apply to Covered Models, and a conversation on a message thread follows the thread's own retention because message threads aren't ZDR eligible. For HIPAA, async tools are not eligible.

ZDR eligibility doesn't carry over to HIPAA. Both entries apply to `/v1/messages` requests that use the wait tool or include tool results with `status: "running"`.